# Worked example: three restrictions through the Claude Code page

An admin wants Claude Code to stay out of a project's `secrets` folder, to block one model, and to run without workflows. Restrictions with no field of their own in the Enterprise Admin Console go on its **Claude Code** page, which takes JSON in the `managed-settings.json` format.

The admin opens **Organization settings > Products > Claude Code**, enters one JSON object, and clicks **Save changes**:

```json
{
  "permissions": {
    "deny": ["Read(./secrets/**)"]
  },
  "deniedModels": ["claude-opus-4-6"],
  "disableWorkflows": true
}
```

The deny rule blocks reads of `secrets` in the current directory. `deniedModels` blocks `claude-opus-4-6`, and `disableWorkflows` switches workflows off.

Next, the admin considers pasting in the rest of an old `managed-settings.json`. Only part of it would work, because the page accepts a fixed list of settings and Claude Code ignores anything else. A warning below the editor names what is ignored. Allow rules have no effect here, and neither does the default permission mode. Nothing in this JSON can sign in, choose a provider, or choose a model. Only `hooks` and `statusLine` are exceptions to the rule that no setting can run a command or grant a permission.

The reach of the JSON is wider than the terminal. With Claude Desktop 19.56994.0 or later, its hooks and restrictions also apply in Code sessions, whether or not the developer signs in from Claude Code. Hooks saved earlier begin to run in those sessions. For a hook whose `onFailure` is `block`, the admin must install its program on every computer that runs Claude Desktop. Without the program, Claude Code blocks each tool call that the hook matches.